**Q: Why would the same Claude Opus 5.5 price cut be worth more now than it would have been half a year ago?**

The makeup of the bill changed. Anthropic's data on Claude Code from March to September 2026 showed context per request growing roughly 2.6x, so more of what token-billed customers pay for is re-read context. The Claude Opus 5.5 price change cut cache reads by 60%, against 20% for input and output tokens. Anthropic said that, for those billed by token, the change therefore saves more on current Claude Code traffic than it would have six months earlier.